**Reproducing a Console warning in code**

Someone at a karaoke-playlist startup spotted **Failed last check** beside the company's bucket in the Claude Console, and the developer wants the same warning in the team's chat channel.

The bucket is customer-owned storage for Enterprise Frontier Safeguards (EFS, in beta), and the Admin API describes it in an External Storage record. When that record's `status.type` is `available` or `active`, `status.healthy` says whether the bucket passed its latest check. A value of `false` is what the Console displays as **Failed last check**, so the bot posts whenever it reads `false`.

Silence from the bot proves little, because `healthy` can stay `true` after the bucket stops working. The developer adds a second watch for new objects under `slab/`, where Sealed Safety Data arrives.